The Anthropic Python SDK is the client library for calling Claude models from Python, installed with `pip install anthropic`. A program creates a client with `anthropic.Anthropic()` and sends a Messages API request with `client.messages.create`, passing `model`, `max_tokens` and `messages`. The reply is in `message.content`. This example calls Claude Opus 5.6:

```python
import anthropic

client = anthropic.Anthropic()
message = client.messages.create(
    model="claude-opus-5-6",
    max_tokens=1024,
    messages=[{"role": "user", "content": "Hello, Claude"}],
)
print(message.content)
```